Three hours into building a feature in a large TypeScript monorepo, an engineer notices that his assistant's replies have slowed. Along the way he had it trace how a service handles auth, find the shared util for date formatting, and check the design system for a similar component.

Anthropic's guide to Claude Code subagents explains the cause: long Claude Code sessions accumulate weight. Every file read, every tangent explored and every half-finished thought stays in the context window, which slows responses and drives up token costs. The guide's remedy is to move side tasks out of the main session and into subagents, isolated Claude instances that each have their own context window and return only the result. None of his three errands needed the full project context, so he could have asked for them to run as subagents, in parallel.